**Delivering the output once the build ends**

Yuki's build finished minutes after Claude Code started it, and the original call was answered long ago with a job handle. She needs somewhere to put the compiler's summary.

With the Model Context Protocol (MCP) tasks extension, the output goes in the server's reply to `tasks/get`, the status request that Claude Code repeats. The server sets `status` to `completed` and places the normal `tools/call` result in a top-level `result` object, which Claude Code gives to Claude:

```json
{
  "resultType": "complete",
  "taskId": "build-7f3a9c2e",
  "status": "completed",
  "createdAt": "2026-10-22T14:03:07Z",
  "lastUpdatedAt": "2026-10-22T14:09:41Z",
  "ttlMs": null,
  "result": {
    "content": [{ "type": "text", "text": "Build succeeded: 212 files, 0 warnings" }]
  }
}
```

If that `result` contains `isError: true`, Claude Code reports it as a failure, even though the status is `completed`.